An insurance broker's IT generalist is asked to "add some AI and help features": meeting summaries, a chat helper for staff, and a way for agents to walk customers through a long online application.

The use-case index of the `zoom-general` skill, in the partner-built Zoom plugin for Claude (anthropics/knowledge-work-plugins), breaks that request into separate guides. "AI Companion Integration" connects Zoom AI Companion capabilities into an app workflow. "AI Integration" adds summarization, transcription, or assistant logic using Zoom data surfaces, which covers the summaries. "Team Chat LLM Bot" builds a Team Chat bot whose responses come from an LLM (large language model). For the application process, "Customer Support Cobrowsing" implements customer-agent collaborative browsing support flows, and "Form Completion Assistant" builds guided flows for form filling and completion assistance.